A journalist writing about automation in software teams wants a concrete number: what share of a company's code changes might an agent author in a year? Delivery Hero named one. Rodrigue Schäfer, Vice President of Platform, said in the Claude customer story: "Every fifth pull request that's merged, we want that to be done by Herogen in 2026." A pull request is a proposed code change for review, and Herogen is Delivery Hero's autonomous software delivery agent. At the time it accounted for about 9% of all pull requests, so one in five was a goal well above the current level. Schäfer acknowledged this: "It's a very ambitious target, but we're betting on the improvement in LLMs, especially in Claude, to help us with that."